Naming a Claude Code session with `/rename` or `--name` normally changes the terminal tab, replacing the title generated from the conversation with your chosen name. You can keep the generated title on the tab and still have a named session that `/resume <name>` and the session picker find. The way to do it is to set `terminalTitleFromRename`, a Boolean that defaults to `true`, to `false` in a user, project, local, or managed settings file:

```json
{"terminalTitleFromRename": false}
```